**Files going out without a confirmation after the first one**

A technical writer, Ethan, approved a prompt on Monday when Claude Code sent a draft to his team's document-review integration. On Wednesday, in a new session, a second file went to the same place with no question, and an upload to Google Drive never asked at all.

Both outcomes match how file transfers to claude.ai connectors (beta) work; a connector is an MCP server connected through claude.ai. The permission prompt is tied to the first transfer from a computer to each connector other than Google Drive, Gmail and Microsoft 365. Any other file can go without a prompt, as the permission mode and rules allow. That covers files sent in later sessions on the same computer and every upload to those three services.

Ethan should check his permission mode and permission rules, since they decide whether those sends go unprompted.